Sometimes a large area is closed to reads in the Claude Code sandbox, either by a `denyRead` entry or because it is hidden by default, and one path within it needs to be readable again. That exception is written as a path string in the `sandbox.filesystem.allowRead` array, which has no value until you set one. Opening a whole directory this way leaves the exact and wildcard `denyRead` entries that fall within it in force.